**Importing and using `JsonSchemaLocalValidation`**

`com.anthropic.core.JsonSchemaLocalValidation` is the import that lets Claude Java SDK code switch off the SDK's own check of a structured outputs schema. Its value `NO` goes after the schema class in the `outputConfig` call, and it is meant for cases where the local check causes compatibility issues. Remote checking is unaffected: the Claude API validates the JSON schema on receiving the request.

```java
import com.anthropic.core.JsonSchemaLocalValidation;
// ...
.outputConfig(BookList.class, JsonSchemaLocalValidation.NO)
```